**How to run an exam forecast with the claude-for-legal law-student plugin**

The exam-forecast skill in the law-student plugin of Anthropic's claude-for-legal GitHub repository reads a professor's past exams, finds recurring patterns such as subject weighting and issue-spot traps, and forecasts what the upcoming exam is likely to emphasize.

1. **Start the skill.** Invoke it with a class name and the past exams, shared directly or as paths:

```
/law-student:exam-forecast [class name, with past exams shared or paths to them]
```

The skill is also meant for moments when a student says "what's on the exam", "analyze past exams" or "predict the exam", or simply shares past exams.

2. **Let it load your profile.** Its first action is to read the plugin's config file for the class, professor, exam format and, if it was captured, the syllabus:

```
~/.claude/plugins/config/claude-for-legal/law-student/CLAUDE.md
```

3. **Supply the exams.** PDFs, pasted text and file paths are all accepted. A syllabus for the current class is optional and shows what has been covered to date.

4. **Answer the intake questions.** Be ready to say which class the forecast is for and how many past exams from this professor you have. You will also be asked whether they come from the same course or from different courses the professor teaches, and whether any are take-home, open-book or otherwise different in format from your upcoming exam. The skill asks for the current syllabus at this step too.

5. **Find the saved result.** The forecast is written to a dated file in a folder for the class:

```
~/.claude/plugins/config/claude-for-legal/law-student/exam-forecasts/[class]/forecast-[YYYY-MM-DD].md
```

Read that file as a weighting heuristic for dividing study time. The skill frames it that way and does not present it as a prediction of the exam's contents.